**Data room diligence in Claude Cowork**

During an acquisition, the seller uploads contracts, consents and schedules to a data room, and the buyer's lawyers review them for problems. Claude Cowork can take on this review as a legal task: Claude reads the documents in a connected data room, flags the material issues, and drafts the diligence summary. Every line of that summary is cited to the document it came from.

Connectors carry the material in and out, and each tool needs a connector of its own. The user controls the permissions and access that Claude receives. On the input side, the Box connector or the Datasite connector lets Claude read the room itself. Because the review then runs against the live, indexed document set rather than a zip file downloaded earlier, documents uploaded late are still picked up. On the output side, the iManage connector writes the document index, the issues list and the diligence summary back to the matter workspace. With the Microsoft 365 connector, the index arrives as an Excel file and the summary as a Word document, ready for the deal team.

Teams that want a prepared starting point can add the Corporate Legal plugin, one of twelve practice-area plugins built for legal teams. Its scope is wider than a single data room review. It runs M&A diligence at scale with cited tabular review, builds disclosure schedules and closing checklists, drafts board consents and minutes in house format, and tracks entity compliance deadlines across jurisdictions.